**Getting Claude API spans into an existing collector with one command**

Kwame's company already runs an OpenTelemetry collector behind `https://gateway.example.com`. As the organization's infrastructure lead, he wants trace data from every Claude API workspace to land there.

He creates a telemetry destination, a beta Claude API object that registers the collector's OTLP/HTTP endpoint:

```bash
curl https://api.anthropic.com/v1/organizations/telemetry_destinations \
    -H 'Content-Type: application/json' \
    -H 'anthropic-version: 2026-10-21' \
    -H "Authorization: Bearer $ANTHROPIC_API_KEY" \
    -d '{
          "endpoint_url": "https://gateway.example.com",
          "workspaces": {
            "type": "all"
          }
        }'
```

The `workspaces` type `all` covers every workspace of the organization. The `endpoint_url` is the base URL: it must use `https` and a hostname, and it leaves off `/v1/traces`, which the API appends on delivery. The new destination starts in state `enabled`. An organization can have at most 10 destinations, including disabled ones.